**Bumped effort to `xhigh` on claude-opus-5-6 with compaction enabled. Still fine to leave `max_tokens` at 16,000 and not stream?**

Change both settings. For threshold compaction on Claude Opus 5.6, 16,000 is the general minimum, but at the `xhigh` or `max` effort level you should set `max_tokens` to at least 64,000 and stream the response.

The limit matters because threshold compaction (beta header `compact-2026-01-12`, edit type `compact_20260112`) writes its summary of older context inside the same request, and `max_tokens` caps that summary. Claude Opus 5.6 writes long summaries. If the cap is too low, the summary can be cut short or be missing entirely, and the API gives no error to warn you.